A newsroom developer already has a fact-checking agent and wants it to search the paper's private archive. Starting a Claude Managed Agents session in the Claude Console, she picks her existing agent and can't add the archive's MCP server.

This is how the **Create session** dialog box works: it can add MCP servers only to a new agent. Her archive server is reached through an MCP tunnel, a research preview feature of Claude Platform that routes traffic to MCP servers in a private network, and attaching it in this dialog box means creating an agent there.

She opens the **Agent** dropdown menu, selects **Create new agent**, and types a name such as "Archive checker" in the **Name** field. She can then click **MCP server** under **MCP servers** and choose her tunnel. The Console saves the new agent when she clicks **Create session**.